A grant writer's script must produce body text in 12-point Arial throughout. His first draft set the size to 12, and he is unsure whether that number means what he assumes.

In the `docx` JavaScript library the `size` value is double the point size. The docx-js.md tutorial in the Resume Generator demo from Anthropic's claude-agent-sdk-demos repository labels 24 as 12pt, 28 as 14pt and 32 as 16pt, so his 12-point body text needs 24.

The document-wide font goes in `styles.default.document.run.font`, which saves repeating it on every run. The tutorial picks Arial, calling it universally supported:

```javascript
const doc = new Document({
  styles: {
    default: { document: { run: { font: "Arial", size: 24 } } } // 12pt default
  },
  sections: [{ children: [/* content */] }]
});
```